**Q: I've written a Python function that looks up weather. How do I describe it to Claude so it knows the function exists and what to send?**

Add a definition to the `tools` list of your Claude Messages API request. It has three parts: a `name`, a `description`, and an `input_schema` that describes the input. For a weather tool that takes one required string:

```python
tools = [
    {
        "name": "weather",
        "description": "Get current weather information for a location.",
        "input_schema": {
            "type": "object",
            "properties": {
                "location": {
                    "type": "string",
                    "description": "The location to get weather for.",
                }
            },
            "required": ["location"],
        },
    }
]
```

The `location` string sits under `properties`, and `required` lists it as mandatory. In the Anthropic Python SDK, pass the list as `tools=tools` to `client.messages.create`.